In the Claude Agent SDK for Python repository, main receives new version information once the release PR has been reviewed and merged. That pull request contains an auto-generated `CHANGELOG.md` entry, the bundled Claude Code CLI version in `src/claude_agent_sdk/_cli_version.py`, and version updates to `src/claude_agent_sdk/_version.py` and `pyproject.toml`. Both the PR and the release branch holding the version updates are created by the GitHub Actions release workflow, `.github/workflows/publish.yml`.